An entry in `workflows.predefined_agents` is an agent that a dynamic workflow run in Claude Managed Agents (beta) can use, and it runs with its own configuration. The treatment matches that of a roster agent, meaning an agent that a coordinator can delegate to within a multiagent session. A delegated agent's thread takes its model, system prompt, tools, MCP servers and skills from that agent's own config, and a listed agent works the same way inside a run.